Inside a comic-book publisher's network, the proxy sends the name `scripts` to the MCP server that stores story drafts, and that server listens on the path `mcp`. The developer of the continuity-checking agent has to turn those two facts into an address.

An MCP tunnel (research preview on Claude Platform, routing traffic to private MCP servers) has an assigned **Domain** shaped like `abcd1234.tunnel.anthropic.com`. A tunneled server's URL is a subdomain of that domain followed by a path.

The Claude Console builds it while the developer creates a Claude Managed Agents session. In the Create session dialog box, after selecting the tunnel on the server's card, she enters `scripts` in **Subdomain**, matching the proxy's `routes` map, and `mcp` in **Path**, matching what the server expects. She then checks that **Resolves to** reads:

```
https://scripts.abcd1234.tunnel.anthropic.com/mcp
```